**Files with no Purview label answer**

Project files never come with Microsoft Purview sensitivity label information in the Claude Compliance API. Other files can lack it too, for example a file uploaded when Anthropic had not enabled this field for the organization. In each case no answer is available, which is different from the file being unlabeled. Get file metadata (`GET /v1/compliance/apps/chats/files/{claude_file_id}`) expresses this by returning null for `purview_sensitivity_labels`.